**Q: My understanding is that the USAFacts connector for Claude pulls from just one agency, the Census Bureau. Is that right?**

No. According to its Claude marketplace listing, the USAFacts Government Data Connector gives answers centered in real data from dozens of federal sources. The Census Bureau is one of the examples named, alongside BLS and Treasury, and those three are only samples from a longer list. The listing also says the data comes with added context, which is there to help Claude interpret and explain the numbers. USAFacts organizes and maintains the government data that the connector supplies.